Over a decade, a plant's IT team wrote custom code and connections that link order entry to the warehouse. The operations director's worry is simple: on the day the company switches to the new system, will shipments still go out? That switch is called the cutover. Tessera AI, a Claude-powered product on the Claude Marketplace, speaks to this under "Keep the business running." According to its listing, Tessera's agents remediate custom code and integrations, meaning they fix them up for the change, so that mission-critical functions survive the cutover. The order-to-warehouse links are exactly this kind of custom integration. The outcome is Tessera's claim about its agents, and the director plans to ask Tessera how it would apply to the plant's own code.